**Claude Academy enrollments: only 20 come back, newest first. How do I get more, oldest first?**

Those are the defaults of the Admin API's enrollments endpoint, and three optional parameters change them:

- `order_by` picks the sort field, either `created_at` (used if you send nothing) or `updated_at`.
- `order` picks the direction, either `desc` (the default) or `asc`.
- `limit` sets the number of enrollments per page. It accepts 1 to 1,000 and defaults to 20.

For the earliest enrollments first, in the largest page allowed:

```
GET /v1/organizations/academy/enrollments?order_by=created_at&order=asc&limit=1000
```

Switch `order_by` to `updated_at` to sort by last change. Since 1,000 is the ceiling for one page, larger result sets take several requests, each passing the previous response's `next_page` as `page`.